Someone who wants to generate new investment ideas or study a publicly traded business in depth while working within Claude can find a Claude marketplace plugin described for that purpose. Its listing claims coverage of any publicly traded business and names proprietary Canary datasets, intelligence and synthesis as the basis for the analysis. The plugin is called Canary Data.